**`agent_id` and `parent_agent_id` on Claude Code tool spans**

`agent_id` and `parent_agent_id` are attributes on the `claude_code.tool` spans that Claude Code emits through OpenTelemetry (OTEL). Both arrived in version 2.1.145 on May 19, 2026. The release also fixed trace parenting for background subagents: their spans began to nest under the span of the Agent tool call that had dispatched them.